**When agent view fits**

Agent view, the Claude Code screen opened with `claude agents` and currently in research preview, suits situations where you have several independent tasks that Claude can work on without you watching every step. For example, dispatch a bug fix, a pull request review, and a flaky-test investigation, and each appears as its own row. You read their state at a glance instead of scrolling through transcripts, and you check back when a row needs your input or has a result.